On a whiteboard at a ski-resort operator, someone has written "who can assume these roles?" beside the bucket used by the resort's Claude lift-and-lodging concierge. The developer needs an exact answer for the diagram.

The roles belong to customer-owned storage on Amazon S3, a feature of Enterprise Frontier Safeguards (EFS, in beta). Each of the seven IAM roles has a trust policy with several requirements, all of which apply:

- The caller is a role in Anthropic's AWS account `804820989669`.
- That role's name begins with `anthropic-storage-broker-`, or with `anthropic-review-broker-` when it assumes the `review` role.
- The caller belongs to Anthropic's AWS organization.
- The call carries the customer's external ID.
- The call carries a source identity from the set permitted for that role.

The setup file from the Claude Console contains every role's complete policy.